Who acts and who pays are the questions that separate the Claude options for failing checks and review comments on a pull request. If the work should run in your own sessions, under your identity and against your own usage, that describes auto-fix and the `/steward` command. If it should come from the Claude GitHub App with the organization billed, the feature is PR Steward, an agent in public beta for Team and Enterprise organizations.